**Last phase of the scientific-problem-selection workflow: what is it, and what do I end up with?**

Phase 9 of the Skill 9 Meta-Framework in the Bio-Research plugin's scientific-problem-selection skill is Integration and Synthesis, which uses Skill 8 and is estimated at about 3-5 days. You review all outputs from Skills 1-7 and turn them into a cohesive narrative. The products are an Integrated Project Plan of 4-6 pages, a 3-slide presentation, a 1-page written summary, and a script for a 1-minute elevator pitch. You also create living documents for ongoing use, such as the decision tree and the risk matrix.